The `googlecloud` package gives the Anthropic Go SDK a beta client for Claude Models on Google Cloud (Anthropic managed). It is distinct from `vertex`, which serves the Google-managed offering. Build the client with `googlecloud.NewClient(ctx, cfg)`, where `cfg` is a `googlecloud.ClientConfig`. Provide the workspace through the config's `WorkspaceID` field or the `ANTHROPIC_GOOGLE_CLOUD_WORKSPACE_ID` environment variable.

```go
import "github.com/anthropics/anthropic-sdk-go/v2/googlecloud"
```